`system` on `client.messages.create` accepts two shapes in the Claude API TypeScript SDK. A plain string suits a simple system prompt. An array of text blocks lets a block carry `cache_control: { type: "ephemeral" }`, the cache marker that makes a stable system prompt cacheable. Below, `STABLE_SYSTEM` stands for prompt text that stays the same between requests.

```typescript
// Plain string
system: "You are a helpful coding assistant. Always provide examples in Python."

// Text blocks with a cache marker
system: [{ type: "text", text: STABLE_SYSTEM, cache_control: { type: "ephemeral" } }]
```